`if ($toolResults !== [])` is the guard that belongs around `pushMessages()` when PHP code feeds hand-built tool results to the beta tool runner of the Claude SDK. `$toolResults` starts each iteration empty and gains an entry for every tool call in the message.

```php
if ($toolResults !== []) {
    $runner->pushMessages(
        ['role' => 'assistant', 'content' => $message->content],
        ['role' => 'user', 'content' => $toolResults],
    );
}
// No tool call: leave state untouched so the loop exits.
```

When a message holds no tool call, the array stays empty and the push is skipped. The runner's state is then unchanged, which lets the loop exit.